Planning a school timetable means juggling rooms, teachers, and clashing electives, and the developer of a scheduling tool plans to hand the puzzle to Claude Mythos Preview. She has two questions before writing the request. What happens if she says nothing about reasoning, and how would she ask for reasoning with a token budget attached?

On the Claude API, both answers involve the `thinking` parameter. If the request leaves it unspecified, Claude Mythos Preview defaults to adaptive mode, so routine timetables need no thinking setting. For extended thinking, the request sets the thinking type to `"enabled"` and supplies `budget_tokens` along with it.

Turning thinking off is not among the choices. Claude Mythos Preview always thinks, and `{"type": "disabled"}` returns a 400 `invalid_request_error`. The way out of that error is to omit `thinking` and lower `output_config.effort`.